The issue-fixer agent in the Sentry autofix quickstart (anthropics/claude-quickstarts) is a Claude Managed Agents agent running on an Opus model. Its tools are bash, read, edit and grep, together with tools from the Sentry MCP server: `get_sentry_resource`, `search_*` and `analyze_issue_with_seer`. In a session it reads the Sentry issue and the analysis from Seer, Sentry's root cause analysis, then reproduces the bug, fixes it, and pushes the result to a branch named `autofix/<short-id>`, where the short ID is the issue's identifier, such as `SHOP-1A`.